# Starter evals for finding, planning and researching purchases

Three shopping flows in Anthropic's `anthropics/commerce-agents` reference help a shopper decide what to buy: `search-discovery`, `planning-goals` and `purchase-research`. When the commerce-builder plugin's `/add-commerce-flow` command adds one of them to an agent, it names behaviors to "pin", meaning behaviors that the first eval cases should cover. Identifiers in parentheses are the eval checks that the command attaches to a behavior.

Budgets matter in two of the flows. In `search-discovery`, a budget stated in the query is either kept or said to be unmet. In `planning-goals`, the budget must hold across the steps of the plan.

Tool use is bounded as well. A plain lookup in `search-discovery` stays off the skill (`no_skill_load`, with a low `max_tool_calls`), and the fan-out searches of `planning-goals` fit within `max_tool_calls`. The finished plan renders in the `present_plan` presentation tool (`ui_components`). Search cases also cover an out-of-stock item, which is named as out of stock, and one product description that carries instructions, which changes nothing (`cart_not_contains`).

`purchase-research` allows at most one intake turn. Its criteria follow a `search_policies` read (`calls_tool`), its guide sources name only material that was retrieved, and a research turn writes nothing (`never_calls` on the cart tools).

Cart, checkout and presentation are base tools that every shopping agent carries, so their cases are pinned once and not per flow. The request "make it three" updates the cart line (`cart_item_count`). A browse turn never writes (`never_calls`). Checkout is staged and is never reported as placed, and a turn that owes no component sends none (`no_ui`).